Re-sending source code for a follow-up step is unnecessary when that step can see what an earlier step's tools already returned. This is the reason the April 2026 Claude Cookbook vulnerability detection agent keeps both halves of its threat model together: the bootstrap turn, which reads the code and drafts the model, and the interview turn, which refines the draft using the application owner's answers. The interview turn has the bootstrap's tool results in view because both run in one session of `ClaudeSDKClient`, a class in the Python Claude Agent SDK.